A plan fails right after you import a Slack channel into Terraform and then change its `slack` argument. Why? Changing those IDs destroys the Claude Tag channel resource, exactly as `terraform destroy` or deleting the block would, and channel resources start out protected against all three, whether imported or not. The argument responsible is `deletion_protection`, and the plan keeps failing while it's `true`. Claude Tag's API is in beta, with access limited to Claude Enterprise organizations.